**What Claude for PowerPoint does**

Claude for PowerPoint is an add-in that places Claude inside Microsoft PowerPoint, so that presentation work happens in the application that holds the deck. It is generally available on four plans: Pro, Max, Team, and Enterprise.

Its abilities can be grouped by the state of the deck when the work begins.

When no slides exist yet, Claude for PowerPoint can build a deck from scratch. A person describes the presentation in natural language, and the add-in generates the full deck structure from that description. If the slides have to follow a client's template or a corporate one, the add-in can build the new slides using that existing template.

When a deck already exists, the need is usually narrower. Claude for PowerPoint can make a pinpoint edit, meaning a change to a specific slide, without regenerating the entire deck. It can also work through rounds of feedback while preserving formatting and template compliance, which means that the slides continue to follow the template's formatting rules.

A third group of abilities concerns the content on a slide. The add-in converts bullets into diagrams and into native PowerPoint charts. It can also pull external context into the work through connectors.

These abilities combine in ordinary use. An analyst on a Team plan might describe a project update and receive a draft structure, add two slides in the corporate template, ask for a bulleted list of stages to become a diagram, and then revise one slide after a manager's comments without rebuilding the others.